# Troubleshooting: A Skill or Plugin Isn't Reaching People in Claude Enterprise

**A member can't submit to the organization library.**
Check the Publishing setting, which controls member submissions to the library. With "Off", members can't submit skills or plugins. An Owner can still add a skill for the whole organization directly.

**A submission or an update hasn't appeared.**
Under "Requires review", every submission waits for approval, and so does every later version. Approval comes from an Owner or from anyone whose role has Libraries set to "Can manage".

**The author is also a reviewer, and the item is still waiting.**
No one can approve their own submission. A different eligible person has to do it.

**An approved skill reached only some teams.**
The approver chooses at review whether everyone or specific groups get the skill or plugin. Ask what audience was selected.

**A skill was published that nobody reviewed.**
Publishing may be set to "Open", which lets submissions publish without review.

**A member can't share with a whole group.**
Two things must be true. Share with groups, which is off by default, has to be on, and the target group needs "Share resources with this group" enabled.

**A member can't share with a named colleague.**
Look at Skill sharing, which covers sending a skill, or a plugin the member made, to specific people. It is on by default, but that default doesn't hold if the organization has set a skills preference.

**A colleague received a skill and can't change it.**
This is expected. Skill sharing gives recipients the ability to use the item, not to edit it.